**The four credentials of an MCP tunnel in Claude Enterprise**

An MCP tunnel carries requests from Claude to MCP servers by way of software that you deploy, called the tunnel stack. The stack includes a tunnel client, a proxy and a setup component. When the setup component creates the certificates, the tunnel relies on four credentials: two tokens and two certificates.

Both kinds of token come from claude.ai. An Owner, meaning a person with the Owner or Primary Owner role, creates them and chooses how long each lasts. A token is valid for a single tunnel.

The *connect token* admits a tunnel client to the tunnel so that it can receive the tunnel's requests. The Owner picks 90, 180, or 365 days. Upkeep consists of an Owner creating another token and you putting it in place of the old one.

The *setup token* serves the setup component, which uses it to add, view, and revoke the tunnel's certificate authorities. It lives for 1 or 7 days. Once the install is running the token has no further job, and an Owner revokes it.

The *server certificate* is how your proxy identifies itself to Anthropic. It is good for 90 days. On Helm the chart schedules renewal, whereas on Docker Compose that scheduling falls to you.

The *certificate authority* (CA) signs the server certificate and lasts 5 years. Replacing it is your task, and it calls for a new setup token from an Owner.

| Credential | Lifetime |
| --- | --- |
| Setup token | 1 or 7 days |
| Server certificate | 90 days |
| Connect token | 90, 180, or 365 days |
| CA | 5 years |